# The feature components of the Zoom Video SDK UI Toolkit

The interface of the Zoom Video SDK UI Toolkit, a pre-built video chat UI, is divided into feature components. Each one has a key, and a developer toggles it on or off in the `featuresOptions` object of the session config:

```javascript
featuresOptions: {
  video: true,
  audio: true,
  chat: true,
},
```

Eighteen components are listed in the reference of the partner-built Zoom plugin in Anthropic's knowledge-work-plugins repository. Fifteen need no paid plan, and nine of those make up the core of a call.

| Key | What it provides |
|---|---|
| `preview` | Pre-session device selection, virtual background |
| `video` | Video layout for sending and receiving |
| `audio` | Audio button and controls |
| `share` | Screen sharing |
| `chat` | In-session chat |
| `users` | Participant list |
| `settings` | Device config, virtual background, stats |
| `viewMode` | Grid/speaker view options |
| `leave` | Leave/end session button |

Six more are also available without a paid plan. With `invite`, people are invited via a link, and `theme` allows theme color selection. A session feedback form comes from `feedback`, while `troubleshoot` provides Zoom Probe SDK troubleshooting. The breakout rooms button has the key `subsession`, and media file playback has the key `playback`.

A paid plan is required for the remaining three. They are cloud recording (`recording`), joining by phone audio (`phone`) and live translations (`caption`). Two pairs are worth keeping apart: `playback` plays media files with no paid plan whereas `recording` is paid, and `audio` needs no paid plan whereas `phone` does.